**Fetching MCP icons: no credentials, same origin**

Icon fetching in the Model Context Protocol (MCP) specification 2026-07-28 follows two required precautions. First, consumers fetch icons without credentials, so the request carries no cookies, no `Authorization` headers and no client credentials. Second, consumers verify that icon URIs are from the same origin as the server, which minimizes the risk of exposing data or tracking information to third parties.